Between sending a first message to a Claude Managed Agents session and attaching a listener, there is a window in which the agent may already be at work. Anything it emits in that window goes unseen, because nothing is consuming the event stream yet. A client closes the window by swapping its order of operations, so that the stream is open before the kickoff event goes out. In the TypeScript SDK this means awaiting `client.beta.sessions.events.stream()` ahead of `client.beta.sessions.events.send()`, an order known as stream-first, then send.